An inventory chatbot for a furniture retailer calls two models. After the system prompt is edited mid-conversation, requests to Claude Opus 5.6 come back with a 400 error, while some requests to Claude Opus 5.5 go through. The developer is tempted to treat the quiet ones as fine.

Both sets of requests failed the prefix check, which verifies that `system`, `tools`, and earlier messages haven't changed since Claude produced each thinking block. Whether a failure gives a 400 depends on the model. With `prefix_mismatch_behavior` unset and outside the Message Batches API, Claude Opus 5.6 returns a 400, and Claude Opus 5.5 has a possible 400. In the no-error case on Claude Opus 5.5, the failing blocks reach the model and are billed, and it works from reasoning about content that has since changed. The defensive design handles both cases: the rejection and the request with no error.